Someone reading `get_current_datetime` can tell that it fetches the present date and time, and `date_format` plainly refers to how that value is formatted. Identifiers like these show their purpose without further explanation. For Python tool functions that Claude calls in a Claude API application, this is the practice of using descriptive names, and it applies to parameter names just as much as to the function name.